**Background tasks stopping after an organization sign-in in VS Code**

*Q: I signed in to our company's organization from Claude Code in VS Code, my open chats restarted right away, and a background task died. Shouldn't it have waited?*

If the organization is managed in Anthropic's Enterprise Admin Console, it no longer waits. Claude Code 2.1.336 (December 3, 2026) changed open chats in VS Code to restart after a sign-in to such an organization without waiting for background tasks. A notice names the tasks that stopped, so look there to find out exactly which work was interrupted. If a background task matters to you, let it finish before you sign in to the Enterprise Admin Console organization.